**Troubleshooting: Managed Agents Stream Requests That Fail or Show No Previews**

These entries apply to the Server-Sent Events streams of Claude Managed Agents (beta), including live previews, the `event_start` and `event_delta` events that show assistant text while it is generated.

**The stream URL returns 404.**
Check the path and the IDs first, then check the headers. The thread endpoints are gated behind the managed-agents beta header, and a request that lacks it finds no endpoint at all. A common path error is copying the session-level shape onto a thread:

| Path | Status |
| --- | --- |
| `GET /v1/sessions/{id}/events/stream` | Valid, session level only |
| `GET /v1/sessions/{sid}/threads/{tid}/stream` | Valid, one thread |
| `/threads/{tid}/events/stream` | Does not exist |

**The request returns 400 and the error names `event_deltas`.**
The `event_deltas[]` query parameter selects which event types to preview. It takes exactly two values, `agent.message` and `agent.thinking`, and a request may carry up to 100 values. Look for an unsupported type or a list that has grown past that limit.

**Buffered events arrive, but `event_start` and `event_delta` never do.**
There are two explanations. One is that this particular connection was opened without `event_deltas[]`. The opt-in belongs to the connection, so another connection that opted in on the same session does not enable previews here. The other is that the turn ran on a thread other than the one being read. Call `GET /v1/sessions/{sid}/threads` to list the threads and find the one that ran, then open that thread's stream with the parameter set.

**Text previews work, but tool calls are never previewed.**
That is expected behavior. A connection previews only assistant text on its own thread, which excludes tool use, tool results and MCP results.